Lining up LinkedIn Campaign Manager with web analytics and a CRM involves click/view windows, campaign categories, deduplication of conversions and maturity. Automations.app's Claude marketplace plugin, LinkedIn Ads Optimizer – Automations.app, includes a skill that does this reconciliation across those areas, and that skill is `linkedin-ads-attribution`.